**The clickhouse-js-node-coding skill**

`clickhouse-js-node-coding` belongs to the ClickHouse Best Practices plugin in Claude's marketplace. It is for writing idiomatic application code with the ClickHouse Node.js client, which is identified as `@clickhouse/client`. The skill's description says to use it whenever a user is building against that Node.js client, and the activities it names include configuring the client and pinging.